**Q: I run several hooks in Claude Code and struggle to tell which one is slow or producing too much output. Did 2.1.280 add anything for that?**

It added help on both counts. For output, Claude Code 2.1.280 extended the `hook_execution_complete` OpenTelemetry event with two pieces of data: hook output sizes, and the number of oversized outputs that were saved to a file. For slowness, the release improved the timeout notice for UserPromptSubmit hooks and the debug log, so that both name the hook command that timed out. With several commands configured, the notice or the log identifies the one that hit the timeout.